**A private key turns up where it shouldn't**

Anyone holding the key that signs agent grants can sign as any agent, and a leaked key works until every authorization server drops it. Two actions cut it off. Without delay, carry out each leak rule from the issuer setup for agent identity, remembering that authorization servers are receivers too. Then ask every authorization server to revoke the tokens of your agents, bearing in mind that revocation can leave a token usable until expiry. This is the response to a signing key leak for workload authorization grants, in beta for self-hosted Claude Managed Agents.